**Follow the error message, or keep retrying?**

A script that retires a `draining` Amazon S3 bucket from Enterprise Frontier Safeguards (EFS, in beta) has a branch to handle. Its first Admin API delete of the External Storage, Anthropic's record of the bucket, fails with 400 and `external_storage_in_use`. If removal hasn't begun, the error's message explains what to do. If it has begun, it can't be undone, and the script should resend the delete every few minutes until one goes through. To tell the cases apart, get the External Storage and check whether `status.removal_started` is `false` or `true`.